**The `env` block of an MCP server in `claude_desktop_config.json`**

For an MCP server defined in `claude_desktop_config.json`, that server's `env` block is where its environment variables are set. The order of steps is to quit Claude Desktop, set the variable in the block, then reopen Desktop. This procedure replaces the usual method for local sessions in the Code tab, which is adding variables to a saved local environment.